Higher effort is the first remedy when Claude Sonnet 5.5, doing agentic coding at `low` or `medium`, pauses to confirm a plan, asks something it could answer itself, or asks whether to continue a multipart task. To leave effort unchanged, add this to the system prompt:

```text
Keep working until everything the user asked for is done, and only stop to ask when you can't go on without the user or before a risky step.

When the work the user asked for is done and checked, stop and report. Don't add features, tests, files, docs, or refactors that weren't asked for. If you think one would help, mention it at the end instead of doing it.
```

Sessions become longer and costlier. Your own rules on risky or irreversible actions must stay in the system prompt.